Out of habit from setting up other services, an IT administrator placed a new ownership record under a prefixed name, `_mcp-auth.example.com`. The developer who asked for it reports that logging in to publish their MCP server does not work.

DNS authentication for the official MCP Registry (in preview) looks for an MCPv1 TXT record at the exact domain passed to `--domain` in `mcp-publisher login dns`. With `--domain "example.com"`, the record belongs at `example.com` itself and not at a selector, meaning a prefixed name such as `_mcp-auth.<domain>`.

The Registry recognizes this mistake in two known places. If it finds a well-formed MCPv1 record at `_mcp-auth.<domain>` or `_mcp-registry.<domain>` but none at the requested domain, it returns a specific error identifying the misplaced record. The administrator needs to publish the record at the requested domain.